**Q: Fastest way to make my own GitHub App for Claude Code Action?**

Use the pre-configured app manifest, which is both the fastest and the recommended route for creating a custom GitHub App to use in place of the official Claude app. Download the Quick Setup Tool, a file called `create-app.html`, and open it in your web browser. What you click depends on who will own the app:

- For a personal account, click "Create App for Personal Account".
- For an organization, enter the organization name and click "Create App for Organization".

The tool automatically configures all required permissions and submits the manifest. GitHub then shows a preview of the app configuration for you to confirm.